# Troubleshooting: NPI Registry Integration in Claude Code

The NPI Registry integration gives Claude programmatic access to the Centers for Medicare & Medicaid Services (CMS) NPPES NPI Registry API v2.1. Healthcare IT developers can use it when building provider lookup features or validating NPI numbers in EHR systems.

**Symptom: you are not sure the integration is connected.**

Retrace the Claude Code setup in order. The marketplace is added first, and the plugin is installed second:

```
/plugin marketplace add anthropics/healthcare
/plugin install npi-registry@healthcare
```

A restart of Claude Code follows the install. After restarting, run `/mcp` to verify that the server is connected.

**Symptom: an NPI fails validation.**

A National Provider Identifier (NPI) is a unique 10-digit number that HIPAA requires for covered US healthcare providers. The `npi_validate` tool tests two things, the format and the Luhn check digit. Compare the number against your original record and confirm that it has 10 digits.

**Symptom: an NPI passes validation, but you learned nothing about the provider.**

Validation with `npi_validate` runs instantly and locally, with no API call. Retrieving the provider's record is the job of `npi_lookup`, which a prompt such as "Look up the provider with NPI 1679576722 and show me the license numbers and states on their record" calls for.

**Symptom: a record shows a license number, and you need to know whether it is active.**

License numbers and states are provider-reported. Check with the state licensing board.